**Q: Our notes say commits from a lifecycle hook fail under `--configure-git` unless we turn signing off. Still true for the Claude Code self-hosted runner?**

Only for older runners. Before v2.1.280, the runner set none of the lifecycle-hook git settings, and under `--configure-git` a commit made from a hook failed unless the hook passed `-c commit.gpgsign=false`.

On v2.1.280 or later, commits from a `checkout` or `post-session` hook are signed as the session when the runner uses `--configure-git`. Without that flag, `commit.gpgsign` and `tag.gpgsign` are `false`. If your hook still passes `-c commit.gpgsign=false`, its commits stay unsigned even with the flag. Self-hosted environments are in public beta on Team and Enterprise plans.